**Halfway through a long agent run I need to change a rule, say "stop writing to the main branch". Do I have to choose between rewriting `system` and keeping the model's reasoning?**

You can have both. On the Claude API, append the rule as a mid-conversation system message after a user message:

```json
{"role": "system", "content": "Do not write to the main branch."}
```

It carries system-prompt authority, so it is as strong as a re-rendered prompt. On models with preserved thinking, where each `thinking` block is checked against the conversation that produced it, the message invalidates nothing earlier. It joins the record that later blocks are checked against, so persist it and replay it unchanged. On Claude Fable 5.2 a plain message like this needs no beta.